**I'm setting up Claude on Google Cloud, the Anthropic-managed version. Can I set a US default for the workspace and be done?**

No. On Claude Models on Google Cloud (Anthropic managed), the workspace's inference geo settings (where inference runs) are not configurable, and neither is workspace geo (where data is stored at rest). Data residency there is available through the Messages API, so send `inference_geo` on the request:

```json
"inference_geo": "us"
```

Supported models on this platform are Claude Fable 5.2, Fable 5.1, Fable 5, Mythos 5.2, Mythos 5.1, Mythos 5, Opus 5.6, Opus 5.5, Opus 5, Opus 4.8, Opus 4.7, Opus 4.6, Sonnet 5.6, Sonnet 5.5, Sonnet 5, Sonnet 4.6 and Haiku 5.5.